**Design note: an invoice extraction service on the Claude Messages API**

The service receives photographed invoices, extracts their fields and records them through a tool of our own. These are the Claude features selected and the reason for each.

**Input.** Vision lets Claude read and analyze images sent to it, so the photographs go to the model as images.

**Response shape.** Structured outputs make Claude's response follow a JSON schema that we provide. We will not write that schema by hand. The SDKs include typed structured output helpers, which build the JSON schema from a type in our code and parse the response back into that same type.

**Tool arguments.** Tool inputs are covered by a different feature. Strict tool use makes the inputs that Claude passes to a tool follow that tool's JSON Schema, so the recording tool will use it.

**Ensuring the call happens.** In the recording step a prose reply is useless to us. Forced tool use makes Claude call a tool instead of answering directly, and it can require either some tool or one specific tool. We want the specific one.

**Live preview, rejected.** We considered fine-grained tool streaming, which sends a tool's input to the client as Claude writes it, without the server buffering and checking the JSON first. On models later than Claude 5.5, however, the input of a strict tool can arrive in larger parts or all at once. Because our tool is strict, a smoothly filling preview cannot be assumed on those models, and the interface will not depend on one.